**Where to copy organization plugins on Windows, Linux, and macOS**

An administrator copying plugin folders onto devices for Claude Desktop on 3P needs a different destination for each operating system. Windows devices use `C:\Program Files\Claude\org-plugins\`. Linux devices use `/etc/claude-desktop/org-plugins/`, provided they run Claude Desktop 18.35363.0 or later. Macs use `/Library/Application Support/Claude/org-plugins/`. All three paths are the platform-specific forms of one system-wide folder that the app loads plugins from, called the organization plugins directory.